Claude Tag may propose a rollback when it investigates a latency alert, and the on-call engineer should verify the proposal before approving it. The check has two parts: open the pull request that Claude linked and open the latency dashboard. Then confirm that the deploy came before the latency rise. Claude runs the rollback only after the on-call engineer approves it in the alert's thread, so this check comes first.